**No retention line in the file? Add one anyway**

A missing retention line is no reason to skip the setting during a self-hosted Claude Managed Agents restore, because idle sessions can have their files removed when sandboxes start. Write `0` into the starting release's files: as `CMA_SANDBOX_WORKSPACE_KEEP` in `.env` for Docker Compose, or as `dispatcher.retentionDays` in every sandbox values file for Kubernetes. Freshly re-archived sessions and sessions created after the backup need a different safeguard. They lose their files after sandboxes start, so copy their `/workspace` contents out first.